Delivering enterprise software projects in weeks rather than months is the result that Anthropic's Claude Platform customer case study credits to one AI-native software development company's use of Claude. That company is Headstart. Its clients include enterprises in industries like healthcare and financial services, and it defaults to Claude for most coding tasks, having committed to it after Claude 3.5 Sonnet was released.